Claude Code has two web tools, WebFetch and WebSearch, and you can remove the first while keeping the second. From Claude Code v2.1.285 onward, the environment variable that does this is `CLAUDE_CODE_DISABLE_WEB_FETCH`. A value of `1` disables WebFetch and leaves WebSearch usable. To make the choice persist across launches, add it to the `env` block of `~/.claude/settings.json`:

```json
{
  "env": {
    "CLAUDE_CODE_DISABLE_WEB_FETCH": "1"
  }
}
```